A man who sells knitting patterns looks at his Pinterest numbers and cannot tell what they mean. He would like to know which of his posts did best and what is trending, stated in ordinary language.

That is the purpose of pinterest-insights, a component of the MakeBox for Pinterest plugin for Claude. It reads Pinterest analytics, top Pins and trends through MakeBox for Pinterest and explains them plainly. The plugin's listing attaches a limit: the explanations come "without forecasts or promised results." The pattern seller can therefore ask which Pins are his top ones, what his analytics show and what the trends are. A prediction of next month's traffic, or a promise that a certain Pin will succeed, is outside what pinterest-insights is described as providing.